"Validation is the biggest holdup and the PoC is the validation," said one team that scanned open-source packages for vulnerabilities, PoC meaning proof of concept. Its verification step had three stages: a scan of the package, generation of a PoC, and deployment of a mock application built on the package so the PoC could be triggered. Anthropic recounts the team's setup and quotes it in the May 27, 2026 guide "Using LLMs to secure source code."